**New to sandboxing here. I'd like Claude Code's sandboxed commands kept out of my home folder, but my project lives in there. What do I write?**

Deny the home directory and re-open the project. Put this in your project settings, `.claude/settings.json`:

```json
{
  "sandbox": {
    "filesystem": {
      "denyRead": ["~/"],
      "allowRead": ["."]
    }
  }
}
```

`denyRead` limits what sandboxed commands can read under your home directory, and `allowRead` makes the listed path readable again. The file you choose matters because of the dot. In project settings Claude Code takes `.` to mean the project root. In user settings (`~/.claude/settings.json`) the same entry resolves to `~/.claude`, so copying the snippet there would re-open that folder instead.